**`anthropic.claude-haiku-4-5` in `availableModels`**

`anthropic.claude-haiku-4-5` is a model ID for Mantle, the Amazon Bedrock endpoint with the native Anthropic API shape. Listing it in Claude Code's `availableModels` setting removes the bare `haiku` alias from the `/model` picker. The ID and the alias resolve to the same model family, so the merge keeps only the more specific entry. To keep versions selectable, also list their version prefixes or full IDs, and substitute a Mantle ID your account has been granted:

```json
{
  "availableModels": ["opus", "sonnet", "claude-haiku-4-5", "anthropic.claude-haiku-4-5"]
}
```